Hash-style access misses the role on message objects created with `.new` in Claude API Ruby SDK v2 (API version `2026-10-21`): indexing with `[:role]` yields `nil`, and converting with `to_h` leaves `:role` out. The value is still available from the `role` method, which the updated code calls:

```ruby
# Before
typed = messages.select { _1.is_a?(Anthropic::MessageParam) }
roles = typed.map { _1[:role] }

# After
typed = messages.grep(Anthropic::MessageParam)
roles = typed.map(&:role)
```